To total everything that went through one API key in Claude's beta Usage and Cost Analytics API, filter on authentication and not on attribution. A personal key's requests are attributed to its linked user, so passing that key's ID to `actor_ids[]`, which selects only requests attributed to the key itself, misses them. The filter that catches all requests the key authenticated is `api_key_ids[]`, written `api_key_ids` in the Python SDK:

```python
rows = client.beta.organization.analytics.usage.list(
    starting_at="2026-09-01T00:00:00Z",
    ending_at="2026-09-08T00:00:00Z",
    api_key_ids=["apikey_01Rj2N8SVvo6BePZj99NhmiT"],
)
```